An empty result greets a developer at a wedding planning platform who queries for Anthropic staff views. The company connected its own encryption key some time ago, so she can't tell whether no views happened or nothing is being recorded. An attached customer-managed encryption key (CMEK) doesn't settle it. Attaching a key can turn on Access Transparency, the feature that writes an `anthropic_access` activity to the Compliance API Activity Feed for each human view of covered content by Anthropic personnel. For an organization that already has a key attached, though, Access Transparency might not be on. The way to find out is to contact the Anthropic account representative. Until she has that answer, the developer shouldn't read the empty list as proof that the content went unviewed.